Tidying up a Google Cloud project, an engineer at a plant-identification app wants every bucket to share one default encryption key. One of those buckets holds data for Claude workspaces as customer-owned storage under Enterprise Frontier Safeguards (EFS), which is in beta.

That bucket should stay out of the cleanup. The EFS setup file sets its default key, and that key shouldn't be changed. Every time the bucket is attached to a workspace, Anthropic checks that the default key is the one the bucket had when it was activated. With a different default key in place, the Admin API attach request returns a 400 error with `error.details.error_code` set to `storage_verification_failed` and an `encryption` check in `error.details.failed_checks`. A team that does want another key on this Google Cloud Storage bucket should contact its Anthropic account team first.